**Patsnap IP Plugin: what's in it?**

The Patsnap IP Plugin, listed in the Claude plugin marketplace, contains one connector and seven skills. The connector is named Patsnap IP and connects to `connect.patsnap.com`. The seven skills each cover a different patent task:

- `competitive-patent-analysis`
- `ip-eou-investigation`
- `ip-fto-search`
- `ip-innovation-harvesting`
- `ip-novelty-search`
- `ip-portfolio-analysis`
- `patent-search-report-reviewer`

Between them, the skills handle analyzing one company's patents, finding third-party products that may use your patents, freedom-to-operate research, turning R&D work into patentable ideas, checking novelty, planning patent protection and reviewing existing search reports.